**Order of steps when starting a Claude Managed Agents run**

To start an agent working, a client of Claude Managed Agents follows a fixed order: create the session (one run of the agent), begin listening, then send the event that starts the work. That starting event is called the kickoff and is one of `user.define_outcome` or `user.message`. Listening means opening the session's event stream, which should already be open at the moment the kickoff goes out.